**Skills added by the Claude desktop app in plugin analytics**

When the Claude desktop app runs Cowork and Claude Code sessions, it adds skills to some of them, for instance Anthropic's built-in skills or the skills a member has enabled on their account. Use of those skills is collected into one row of the beta Claude API endpoint `GET /v1/organizations/analytics/plugins`. An analyst seeing that row should not assume members installed something under its name, since usually they did not. The row's `plugin_name` is `anthropic-skills`.